Protected health information (PHI) includes any individually identifiable health information. For an application built on the Claude API, PHI typically shows up in three places. The first is message content, which means both the prompts you send and Claude's responses. The second is attached files, such as images and PDFs. The third is file names or metadata associated with message content. HIPAA readiness is Anthropic's arrangement for organizations that handle this kind of data.